Tomasz, a warehouse supervisor, mostly asks Claude to tidy up shift notes and reword short announcements. These jobs need no deep reasoning, and he would like his chats and his usage allowance to go further. The right setting depends on the model. On Claude models that offer a thinking toggle, he can turn thinking off whenever he doesn't need Claude's enhanced reasoning. That helps preserve the context window, the amount of information Claude can work with in one chat, and his usage limits. On Claude Opus 5.5 and Sonnet 5.5, thinking is always on, so turning it off is not an option. With those models, and any other where thinking is always on, Tomasz should choose a lower effort level instead, since higher effort uses more tokens.